**Q: Claude support bot is sluggish. Order of fixes?**

There are two steps, in this order. Begin by lowering the effort level on the model you already run, such as Claude Opus 5.6, since a lower effort level produces faster replies. Then measure again.

If responses are still too slow, check whether your setup includes retrieval-augmented generation (RAG, where retrieved information is added to Claude's context), tool use such as a quote-generation call, or long prompts. When any of those keeps replies slow after the effort change, the next move is to try Claude Haiku 5.5. For chat and short tool tasks, run Claude Haiku 5.5 at `low` effort, where it is fastest.